A "Lost connection" card on an idle SSH session that was still connected, and a report of lost output after a reconnect when the output was recoverable, were both false alarms in Claude Desktop's Code sessions. Both were corrected on 2026-08-25. The same work made messages typed during a reconnect reach the host after its return and let a Claude Code upload to the host ride out a short network pause. The release was Claude Desktop v1.37937.0.